A moving company's quote chat walks customers through their home room by room, and each call re-uploads the growing transcript. The developer wants smaller requests while keeping ordinary Python calls.

Message threads, in beta on the Claude API, fit: add a `thread` field to normal requests, whether from an SDK, cURL or the CLI.

```python
client = anthropic.Anthropic()

first = client.beta.messages.create(
    model="claude-opus-5-6",
    max_tokens=1024,
    system="You estimate moving jobs.",
    messages=[{"role": "user", "content": "I have a two-bedroom flat."}],
    thread={"type": "create"},
    betas=["message-threads-2026-08-12"],
)

second = client.beta.messages.create(
    model="claude-opus-5-6",
    max_tokens=1024,
    messages=[{"role": "user", "content": "There's also a piano."}],
    thread={"type": "continue", "previous_message_id": first.id},
    betas=["message-threads-2026-08-12"],
)
```

The first call carries `system` and the full conversation; the second carries only the new message. `model` and `betas` match across both. Keep a local transcript, because a `thread_not_found` 404 requires resending everything in a new create request.